A construction-estimating agent on the Claude API must be nudged to add a waste allowance after each supplier lookup, and its team has not decided whether to adopt beta features. Either choice has a form that leaves the prompt cache intact.

With the beta `mid-conversation-system-clear-at-2026-08-21` (same models and platforms as mid-conversation system messages), a new one-turn message follows each `tool_result` message:

```json
{"role": "system", "content": "Add a waste allowance.", "clear_at": "next_user_message"}
```

Without the beta, a `text` block follows the `tool_result` blocks in the same user message:

```json
{"role": "user", "content": [
  <tool_result blocks>,
  {"type": "text", "text": "Add a waste allowance."}
]}
```

Both forms keep earlier copies, because deleting one makes the cache miss from that point. On Claude Sonnet 5.5, neither form should be sent after every tool result, because the model can ignore them.